**Got a 403 when denying a spend limit increase request**

*"Deny call returned 403. Does this endpoint have its own error codes, and where in the response do I look?"*

It has one. Beyond the general HTTP errors that any method of the Claude API can return, the Deny Spend Limit Increase Request endpoint in the beta organization API (POST `/v1/organizations/spend_limit_increase_requests/{spend_limit_increase_request_id}/deny`) can return the code `sandbox_egress_restricted`, which comes with HTTP status 403.

You'll find the code in the response body as the value of `error.details.error_code`. Inspect that field when you receive a 403 to see whether `sandbox_egress_restricted` is what you hit, and keep handling for the general HTTP errors alongside it.